**Letting git reuse your GitHub CLI sign-in when a watch can't prompt**

On GitHub, `terminal prompts disabled` during a Claude Code `/ship` or `/steward` watch (Claude's follow-up on your pull request) means that git lacked a sign-in it could use without asking. Git can borrow the one from the GitHub CLI, and that change applies to every repository you have on GitHub. Making it also ends the current watch, so afterward you type `/steward` again along with any `+botname` or base branch you gave earlier. The command, run from a separate terminal in the checkout, is `gh auth setup-git`.